**What carries over when calling Claude through Agent Platform?**

An application built on the Messages API that relies on prompt caching, thinking, citations, structured outputs or tool use finds each of those features on Claude Models on Google Cloud (Google managed). Two more are available with conditions attached: fast mode works on supported models only, and Resumable Messages has beta status. For any other feature, its own page in Anthropic's documentation states whether the Google-managed offering supports it.